**Q: Clicks from the browser toolset land in the wrong spot with my Python driver. I'm sending full-page screenshots at a device scale factor of 2. Related?**

Both choices conflict with the coordinate frame. In `browser_toolset_20260801`, coordinates are viewport pixels, in the frame of a full-viewport screenshot. Your driver should capture the viewport, not the full page, at device scale factor 1. If you capture differently, you have to scale the coordinates yourself.

Image size is also your responsibility. The Anthropic Python SDK never resizes an image, so whatever your `screenshot` method returns in `BetaScreenshotResult` is what gets sent, and the API rejects an image that exceeds the model's image limits.